Host participant management in the Zoom Video SDK for Web is split between two objects. The media stream handles audio through `muteAllAudio()`, `muteAudio(userId)` and `unmuteAudio(userId)`. The client handles membership and roles: `removeUser(userId)` removes someone and is host only, `makeHost(userId)` transfers the host role, and `makeManager(userId)` makes a co-host. The Zoom plugin's reference gives this code.

```javascript
const stream = client.getMediaStream();

await stream.muteAllAudio();
await stream.muteAudio(userId);
await stream.unmuteAudio(userId);

await client.removeUser(userId);  // host only
await client.makeHost(userId);    // transfer host
await client.makeManager(userId); // make co-host
```